**Q: My TypeScript Agent SDK app works fine in development. After `bun build --compile`, the executable fails with "Native CLI binary ... not found". The dependency is definitely installed, so what's going on?**

The problem is runtime resolution, not your install. A single-file executable made with `bun build --compile` has a virtual filesystem called `$bunfs`, and `require.resolve` does not work inside it. The TypeScript Agent SDK therefore can't resolve its bundled Claude Code binary and throws `Native CLI binary for <platform>-<arch> not found`.

The workaround has three steps:

1. Embed the platform binary as a file asset, by importing it with `with { type: "file" }`.
2. At startup, call `extractFromBunfs()` from `@anthropic-ai/claude-agent-sdk/extract` to extract the binary to a real path.
3. Pass that path to the `pathToClaudeCodeExecutable` option of `query()`.